**Question:** I just took over admin duties for our Claude Desktop third-party (3P) rollout, and developers want to work on remote servers. What do I need to do?

**Answer:** You need to enable SSH remote sessions, which run Claude Code on a host reached over SSH and require Claude Desktop 1.40609.0 or later. First, confirm that your kind of inference credential works on a remote host, and review who on the host can get it. Second, prepare hosts and devices: each host needs its own network route to your inference endpoint, devices need the OpenSSH client, and Windows devices have further requirements. Third, set `sshHostAllowlist` in your managed configuration, listing only hosts that you trust. In the in-app configuration window, the key appears under **Code surface** while Code is enabled.